# Deciding which Cowork plugins each member gets

Gabriel runs operations for a marketing agency and keeps a shared note telling staff which add-ons they must install in Claude Cowork, which are optional, and which to avoid. New hires rarely read it. The agency is on a Team plan where Chat and Cowork appear as separate options.

As an owner, he can replace the note with plugin controls. On Team and Enterprise plans, owners managing Cowork have four choices for plugins:

- Require them.
- Install them by default.
- Make them available.
- Hide them.

Gabriel can map his note onto these choices. The plugin everyone must have becomes required, the one most people want is installed by default, the specialist ones are made available, and the ones he told staff to avoid are hidden.